**I need to drop a model from our list today. Must everyone restart Claude Desktop, and will their running tasks be cut off?**

Usually neither happens. For third-party (3P) deployments, Claude Desktop v20.12914.0 (2026-12-31) changed `inferenceModels`, the setting that holds your model list, so that a changed list reaches a running app without a restart. The exception is when a setting that needs a restart changes too.

Work already in progress isn't switched. It keeps its model until it ends, even if you took that model off the list. Expect the removed model to stay in use until those running jobs finish.